**`cma-server-admin`, worker variables, and `srt`: three exposures**

Three setups in self-hosted Claude Managed Agents could expose a secret on an earlier release, and each can be fixed before you upgrade:

* `cma-server-admin` was given an environment key in place of an ID.
* One of your own workers has the server API key in an environment variable.
* Your own workers use the `srt` sandboxing script.

The upgrade alone doesn't help in these cases, since an exposed secret keeps working until you replace it.